**claude-mythos-5 and claude-fable-5 in Anthropic.Vertex**

claude-mythos-5 and claude-fable-5 are models that the Anthropic C# SDK's Anthropic.Vertex package, used for Claude on Vertex AI, began supporting in version 0.5.0, released on 2026-06-09. The same API addition included support for server-side fallbacks on refusal, meaning fallbacks that the server handles when a request is refused.